A game studio connects Claude to its build-status tools and wants plenty of redundancy. The infrastructure lead sketches two pods in a Kubernetes cluster plus one standalone machine in each of two offices, all behind the same connection.

That sketch exceeds a limit of MCP tunnels in Claude Enterprise. All installs of one tunnel together can run at most three tunnel clients. An install is a copy of the tunnel stack on a cluster or host, and the count is one tunnel client for each Helm pod or Docker Compose host. An added Docker Compose host runs exactly one.

The studio's plan comes to four: two pods and two hosts. It fits by dropping one office host, or by setting the Helm value `gateway.replicaCount` to 1 in the cluster, which leaves one pod and two hosts for a total of three.